**One workspace's use is enough to create the tie**

It takes just one Claude workspace using a customer-owned Amazon S3 bucket for certain resources to count as belonging with that workspace's organization. From then on, a team running Enterprise Frontier Safeguards (EFS, currently in beta) should handle them as tied to the organization. The resources in question are the name of the bucket, its KMS key and its IAM roles.